The same-model comparison measures a cost-search winner against that Claude model at its high effort setting, so both arms use one model. In a measured migration on a frontier-hard eval, where the winner was that tier at medium effort, the comparison gave -46% on means of fresh runs. The cheapest individual run from the selection stage had pointed to -50%. Both percentages were costed from the eval harness's token ledger; priced the way the API bills cached tokens, the reduction runs a few points smaller.